AI Fluency for Scientists (beta) is a course on Claude Academy. It is a structured program that teaches scientists how to approach their work in an AI-fluent way. The course contains 40 lessons and takes about 3 hours in total. It is currently labeled beta, and finishing it does not award a completion badge.